"Relaxed" is the term for how the Anthropic Ruby SDK types its enum parameters, such as `model` and `service_tier`. Such a parameter takes an enum constant or the literal value behind it. Constants keep the tagged type information (the Sorbet type attached to the symbol), while literals like `:auto` and `:"claude-opus-5-6"` are also permissible.

```ruby
anthropic = Anthropic::Client.new
anthropic.messages.create(
  max_tokens: 1024,
  messages: [{role: "user", content: "Hello, Claude"}],
  model: Anthropic::Model::CLAUDE_OPUS_5_6,
  service_tier: Anthropic::MessageCreateParams::ServiceTier::AUTO
)
```